When Claude Desktop on 3P shows a user a code to type in at microsoft.com/devicelogin during Entra ID sign-in for Foundry, it is running the device code flow. That flow depends on "Allow public client flows" being turned on in the Entra ID app registration. It is selected by giving the managed-configuration key `inferenceFoundryAuthFlow` the value `device-code`, which is also what applies by default.